**Zoom IQ conversation write scopes**

The Zoom plugin for Claude lives at `partner-built/zoom-plugin` in the `anthropics/knowledge-work-plugins` GitHub repository. Its OAuth skill includes a reference file, `classic-scopes.md`, which lists Zoom's classic OAuth scopes. A scope is a named permission, and the file gives each one a short description and, in most cases, a list of associated APIs. The content comes from https://developers.zoom.us/docs/integrations/oauth-scopes/. Scopes are grouped by product, and the Zoom IQ group holds the `iq_conversation`, `iq_deal`, `iq_playlist` and `iq_team` scopes, among others.

Two scopes in that group manage conversations. `iq_conversation:write` is described as "Manage your conversations information", and its admin variant, `iq_conversation:write:admin`, as "Manage all conversations information". The descriptions differ, but the two scopes list the same set of APIs.

Four of those APIs create, change or remove a conversation. One adds a conversation by file ID or download URL, and a second adds one by meeting record URL or meeting UUID. A third updates a conversation's host ID to a new host ID, with the conversation identified by its conversation ID. The fourth deletes a conversation by conversation ID.

The word "write" does not mean that the scopes cover only changes. Both also list five read APIs:

- List conversations
- Get conversation information
- Get conversation interactions
- Get conversation content analysis
- List scheduled meetings

An integration that adds a conversation and then reads its content analysis therefore finds both APIs under either of the two write scopes.